**Q: I'm fairly new to front-end work, and I keep seeing "micro-interactions" in design docs. What does that actually cover in something like Anthropic's Canopy app plan?**

Micro-interactions are the small animations that respond to a single user action. The Canopy build plan, which specifies a JIRA-like project management app in Anthropic's archived `riv2025-long-horizon-coding-agent-demo` repository (`prompts/canopy/BUILD_PLAN.md`), lists six and gives each a duration.

Hovering over a button scales it to 1.02 and increases its shadow over 150ms, while clicking scales it down to 0.98 over 100ms. A hovered card lifts over 200ms. Ticking a checkbox draws the checkmark in over 200ms. An opening dropdown fades and slides down over 150ms. Toast notifications take the longest of the six, sliding in from the top over 300ms.